`bundle_plugins` is the object type returned when you read or update the plugins of a Claude Tag Bundle, which loads plugins for Claude in Slack (Claude Tag API, beta, Claude Enterprise only). It carries `bundle_id` and `plugin_ids`, and following an update `plugin_ids` is the new list:

```json
{
  "type": "bundle_plugins",
  "bundle_id": "capp_011CZkZjLP1cWxj5EtMmdgbq",
  "plugin_ids": ["plugin_01Hq3vX8kZcN2mB7pR4tY9wL", "plugin_01Mr2wP7sU3aJ8vX5cY6nS9t"]
}
```

Some entries may be plugins that don't load, deleted ones for instance. An update is allowed to send those entries back.